**I pay for a Claude subscription, so I assume I can use that login for the Claude Security plugin's pull request review. Right?**

No. Pull request review, a beta feature of the Claude Security plugin for Claude Code announced on Nov 24, 2026, can't sign in with a Claude subscription. The review runs through the plugin's GitHub Action, and that Action needs either Claude API access or a third-party provider.

There is also a requirement on where the job runs. The Action needs a GitHub-hosted Linux runner on GitHub.com. Before setting up pull request review, arrange both pieces: that kind of runner, and access through the Claude API or a third-party provider.